`"drop_block"`, a value for `thinking.block_binding.prefix_mismatch_behavior` under the `thinking-binding-controls-2026-08-01` beta header, lets a Claude Fable 5.2 or Claude Mythos 5.2 request continue after failing the Claude API's prefix check, the test for changes before a thinking block. Use it as a stopgap while you fix the edit that causes the failure, since dropping thinking blocks can raise output tokens.

```json
{"thinking": {"block_binding": {"prefix_mismatch_behavior": "drop_block"}}}
```